**`to_display()` in Python: validate, then scale**

`to_display()` is a helper you define for a beta computer toolset driver in Anthropic's Python SDK. It checks Claude's point against the screenshot's size, raises `ToolError` from `anthropic.tools` when the point falls outside, and otherwise scales it to display pixels with integer division. It refuses instead of adjusting, because moving the point into range would click where Claude didn't choose.

```python
from anthropic.tools import ToolError

SCREENSHOT_SIZE = (1280, 720)
DISPLAY_SIZE = (2560, 1440)


def to_display(coordinate: list[int]) -> tuple[int, int]:
    x, y = coordinate
    width, height = SCREENSHOT_SIZE
    if not (0 <= x < width and 0 <= y < height):
        raise ToolError(f"[{x}, {y}] is outside the {width}x{height} screenshot")
    return x * DISPLAY_SIZE[0] // width, y * DISPLAY_SIZE[1] // height
```